A retired bus driver named Walt just got a fitness band and wants Claude on his Android phone to tell him how much he walks. His daughter says the phone needs a hub for health information first, and he has no idea where to look for it.

The hub is Health Connect, Android's centralized platform that gathers data from fitness apps and wearables in one place. Claude for Android reads health data through it. If Walt hasn't set it up yet, he has two routes: find Health Connect in his device settings, or download it from the Google Play Store. Once his band's app is connected to it, Claude can see that app's data with his permission.

Walt also has to meet the conditions for this beta feature: a Pro, Max, or Ultra plan, Android 14 or later, and being a user in the US.